Encryption under a customer-managed key reaches the files of every plugin version in a Claude Enterprise organization that has such a key. One consequence shows up during an outage of that key: looking up a version normally still works, but fetching its files does not. The Plugins API answers that request with status `400` and `cmek_key_network_blocked` or `cmek_key_disabled`, or possibly with `503`. The request in question is the archive download, `GET /v1/organizations/plugins/{plugin_id}/versions/{version}/content`, and it works again once the key has been restored.